**Three situations behind one `workflow_run.error`**

`workflow_run.error` reaches a Claude Managed Agents client (beta) in all three cases involving the server's unlisted limits and rules for workflows, the programs agents write to run many agents:

- Over an unlisted limit when the agent starts the run: the start is refused and there is no run.
- Over an unlisted limit later on: the run can end with `unknown_error`.
- A broken rule that isn't a limit, found after the start: the run can end with `program_error`.